A support engineer receives a ticket saying that the Zoom chat demo "does nothing" when a button is clicked. He cannot tell whether the server or the web page is at fault, and he wants to test the server alone.

The Team Chat runbook in the partner-built Zoom plugin (anthropics/knowledge-work-plugins) recommends backend probes before browser debugging. He sets the base URL to his own host and port and sends three requests with curl:

```bash
TEAM_CHAT_BASE_URL="http://YOUR_HOST:YOUR_PORT"

curl -sS "$TEAM_CHAT_BASE_URL/team-chat/api/config"
curl -sS -i "$TEAM_CHAT_BASE_URL/team-chat/api/bot/token"
curl -sS -i "$TEAM_CHAT_BASE_URL/team-chat/api/channel/list"
```

The three calls probe the app's configuration, the bot token route and the channel list route. Because they go to the backend from the command line, they show how the server responds without the browser involved. He moves on to the browser only after reading these results.